# Week-over-week movers in the daily production report

The `daily-production-report` skill, part of Anthropic's Claude for Manufacturing plugin, assembles the page that a plant takes into its morning production meeting. Step 6 of its workflow sets the current figures beside earlier production days and picks out the biggest improvements and deteriorations, which the skill calls movers.

The step rests on the view that "trend beats snapshot." The skill illustrates this with OEE (overall equipment effectiveness, reported as availability, performance and quality). A reading of 68% that stood at 61% last week opens a different conversation from a 68% that stood at 74%, although the snapshot is identical.

OEE is only one of four metrics that Claude is told to compare:

1. output against plan
2. OEE by component
3. downtime minutes
4. scrap dollars

A movers section limited to OEE, the skill says, has missed the number that the plant manager looks at first. Each mover has a fixed shape: the name of the metric, its value last week, its value this week, and the change between the two.

History for the comparison has exactly two permitted origins, and a previous report page is never one of them. When the skill runs inside Chain 3, the plugin's chain that produces the report overnight, the `morning-plant-pulse` skill hands over stored day records. When the skill runs alone, it compares only against the earlier days that the exports in front of it cover, and the report states that this is the basis.

Sometimes no earlier day exists to compare against. In that case the instruction is to skip the movers section altogether rather than print an empty comparison.